A game studio is designing the table behind its internal admin dashboard, with one row per Slack channel that uses Claude. The first draft makes the Claude Tag `slch_` value the primary key.

That key can go stale. In the Claude Tag API, a beta available only to Claude Enterprise organizations, a channel's `slch_` ID or a workspace's `slws_` ID changes upon removal followed by a new setup, or upon replacement of a channel's record. The old ID then returns `404`.

The studio should key its rows by Slack's own IDs, so that it can look a channel up again. A channel object carries them under `slack` as `workspace_id` and `channel_id`. To recover the current `slch_` ID, the dashboard calls List Slack Channels with `slack_workspace_id`, which is required, and `slack_channel_id`. A result with one item is the set-up channel.